After weeks of ignoring the Claude app on her phone, Beatriz notices that alerts from her Claude Code sessions have stopped. She runs `/config` in the terminal and sees **No mobile registered**.

That warning concerns mobile push notifications for Claude Code Remote Control. The fix happens on the phone: Beatriz opens the Claude app so that it can refresh its push token.

The message may not vanish the moment she does this, because the warning clears the next time Remote Control connects. The app also has to be signed in with the same account and organization she uses for Claude Code in the terminal. If pushes still fail to arrive, iOS Focus modes and notification summaries or Android battery optimization can suppress or delay them.